**Q: If my agent's conversation goes over the limit on a 200K model, doesn't the Claude API just drop the oldest messages and carry on?**

No. Earlier Claude models cap the context window (the tokens the model can take in on one request) at 200K tokens, and as the Claude Cookbook guide to context engineering published March 20, 2026 describes, the API rejects the next request once your context exceeds that limit. For an agent with no context management, that rejection is a hard stop: the task ends midway and the agent cannot continue past that point. To stay under the cap, you have to keep the context small with a strategy such as compaction, tool-result clearing or memory.